An online shop's product manager already pays for a tool that records how visitors move through the site, and she would like to put questions about that data to Claude. Her team's tool is Fullstory.

The Claude plugin marketplace has a listing for this case: the Fullstory plugin. According to its listing, the plugin connects Claude to Fullstory so that Claude can query three kinds of material: behavioral analytics, session replays, and customer experience insights. Those three are the scope that the listing names, so her questions about visitor behavior, recorded sessions, and the customer experience fall within what it describes.

To set it up, she opens the listing at https://claude.com/marketplace/plugins/fullstory. The page offers an install option, and a "View source" link lets her or an engineer on her team look at the plugin's source first.